The lead developer of a courtroom remote-hearing tool plans to build his video window only after the user has fully entered the meeting, which seems the natural moment. The Zoom plugin's Windows Custom UI example for the Zoom Meeting SDK (anthropics/knowledge-work-plugins) advises otherwise: create the Custom UI on CONNECTING, not IN_MEETING, because the SDK needs the video container ready before it starts rendering. When `onMeetingStatusChanged` fires with `MEETING_STATUS_CONNECTING`, the example creates the window, the Custom UI manager and the video container, the surface that holds SDK-rendered video:

```cpp
SDKError err = CreateCustomizedUIMgr(&pCustomUIMgr);
RECT rc;
::GetClientRect(hMyWindow, &rc);
err = pCustomUIMgr->CreateVideoContainer(&pVideoContainer, hMyWindow, rc);
```

The later status, `MEETING_STATUS_INMEETING`, is where the example creates the video elements inside that container and subscribes to participants.